`id_token missing email claim` is a Claude apps gateway rejection, logged as `token exchange failed request_id=<id>: id_token missing email claim`. It means the identity provider isn't including `email` in the id_token, the token that carries the user's claims. The rejection fires only when `allowed_email_domains` is set. Without that setting, the gateway accepts the sign-in and mints a session with no email.